**Q: Someone told me League adopted Claude without ever benchmarking it against the tools it already had. True?**

That is correct, according to Signy Roland, League's AVP of AI Transformation. When Anthropic asked whether League had run an evaluation against what it was already using, Roland answered: "There was no eval." After Opus 4.5 came out in December, the healthcare software company realized it needed to have it and was willing to commit to a minimum spend. Roland said League blew through that minimum very quickly. By Roland's account, it was just a matter of getting it into people's hands and making sure they were actually using it.